A legal operations manager at a mid-sized firm already works in Claude most of the day and wonders whether she can reach her RelativityOne setup from there. She wants to open new cases, look after workspaces and check who has access.

The Relativity plugin in the Claude marketplace covers that kind of work. Its listing, at claude.com/marketplace/plugins/relativity, describes it this way: "Stand up matters, manage workspaces, govern access, and analyze usage in RelativityOne." The plugin carries the tagline "Organize Data. Discover the Truth. Act on It."

To get it, she visits the listing and selects "Add to Claude", which opens in a new tab. Her goals match three of the four listed uses: matters, workspaces and access. The fourth is analyzing usage in RelativityOne.